`versions()` on the Java SDK's beta agents service, reached as `client.beta().agents().versions()`, gives access to the version history of a Claude Managed Agents agent. Its `list` method takes the agent ID, and calling `autoPager()` on the result allows a for-each loop over all versions. Each entry offers `version.version()` and `version.updatedAt()`.

```java
for (var version : client.beta().agents().versions().list(agent.id()).autoPager()) {
    System.out.println("Version " + version.version() + ": " + version.updatedAt());
}
```

An agent accumulates these entries because every update that changes it creates another version.